A developer is adding a new skill to Anthropic's small-business plugin. The skill will produce a web page of reorder suggestions, and she wonders whether to choose her own colors for it. She should not. The plugin, kept in the GitHub repository anthropics/knowledge-work-plugins, has a shared file for this purpose: `small-business/shared/artifact-style.md`, titled "Artifact style — the house look."

That file defines one visual system for the whole plugin. Its aim is that every page a skill produces reads as the same product instead of a collection of unrelated designs. An artifact here is an HTML page that a skill builds for the business owner. The file gives skills two direct instructions: read it before building any HTML artifact, and do not invent a new palette per skill. Her reorder page therefore takes its look from the shared file.